**Onboarding conversation: "I deleted the Secret, so are we done?"**

A new engineer has just finished setup for a Claude Enterprise MCP tunnel on Helm, and a colleague is reviewing the cleanup of the setup token, the credential used during setup.

**New engineer:** The install runs without the token now, so I removed it:

```bash
kubectl -n mcp-tunnel delete secret tunnel-setup
```

**Colleague:** That's the right first move. Did you touch `certificates.setupTokenSecret` in the values?

**New engineer:** No. Should I clear it?

**Colleague:** Keep it. Upgrades and syncs work without the Secret. On Docker Compose you'd skip the Secret and that command altogether. The token itself is still valid, though.

**New engineer:** Even with the Secret gone?

**Colleague:** Deleting it doesn't revoke anything. Until the token is revoked or expires, anyone holding it can add or revoke a certificate authority (CA) on the tunnel. Ask an Owner now to revoke it under **Setup tokens** on the tunnel's page.

**New engineer:** And after that?

**Colleague:** Two more steps. Print the CA fingerprint of each install, then have the Owner compare them with **Certificates** on the same page. A CA that the token added survives the revocation. All three steps run once per token, and you'd skip them only if the tunnel never had a setup token.

**New engineer:** Suppose a listed CA matches nothing of ours.

**Colleague:** Work with an Owner through the procedure to revoke an unused certificate. It starts by ruling out an old CA that an install still serves. If the CA has no explanation after that, we also follow the response to a compromised MCP tunnel, and the Owner having revoked the CA doesn't excuse us from it.